The agents available to a workflow run's plan in Claude Managed Agents can be inspected from Terraform in two parts. Whether the plan may define its own inline agents, which go unsaved, appears in `inline_agents`. The saved agents the plan may use, every one resolved to a specific version, appear in the list `predefined_agents`. These two read-only attributes make up `multiagent.multiagent_20261001.workflows.enabled` in the `anthropic_beta_agent` data source of the Anthropic Terraform provider.